**Finding when a spend limit was removed**

An organization-level spend limit that has disappeared leaves a trace in the activity feed of Anthropic's Compliance API. Removal of such a limit is logged as its own activity, separate from the one for changing the amount or snoozing the limit (`platform_spend_limit_updated`). Among the results of `GET /v1/compliance/activities`, look for entries whose `type` is `platform_spend_limit_deleted`.